**The exam-forecast skill: what it is and what it claims**

Anthropic's claude-for-legal repository on GitHub contains a law-student plugin, and one of that plugin's skills is exam-forecast. A student runs it as `/law-student:exam-forecast`, giving a class name along with past exams or the paths to them. The skill studies earlier exams written by the same professor and looks for patterns in subject weighting, recurring issue-spot traps, favored types of hypo (the hypothetical fact patterns students analyze), and the balance of policy against doctrine. From those patterns it forecasts the likely emphases of the student's upcoming exam.

Its premise is that "Every professor's exam has fingerprints." Hypo structures recur, traps come back, and subject ratios repeat from one exam to the next. The skill limits its own claim, calling its output "A forecast, not a prediction." It cannot tell a student what is on the exam. It can report what past exams contained and what is likely to recur given what the syllabus covers.

The work proceeds in order. Past exams are taken in and the sample size is confirmed. Each exam is analyzed on its own, and then the exams are compared to find what stays stable and what varies. That comparison is combined with the current syllabus to produce subject weights, a likely format, the professor's hobby horses (topics the professor keeps returning to), and a study emphasis.

Two levels of confidence apply. Claude is told to be confident when describing exams clearly in front of it: which subjects appeared, how many questions each topic drew, and how often policy was tested against rule application. Inferences about the upcoming exam carry an `[UNCERTAIN]` tag by default. A topic is reported as appearing in M of the N exams shared, with the note that the professor may emphasize it again or rotate, so the figure serves to weight review time.